**Moving resumable requests to a cloud platform**

A team that has been calling the Claude API directly and now deploys on Google Cloud or Amazon Bedrock switches to that platform's credentials. The team should also read the platform-specific rules before sending anything, since some exist to keep a resumption token from being lost or a cost from rising. Back on the Claude API, the access token can come from signing in interactively with the CLI, or another credential type can be used. These credential checks apply to Resumable Messages, in beta, whether resuming is manual or done by the SDK. On Amazon Bedrock the feature is unavailable in AWS GovCloud.